Forty volunteers share the general Slack channel of a food bank, and the charity's developer plans to hand Claude the donor database's all-powerful admin token there, reasoning that only she will ever ask Claude to use it.

Claude Tag doesn't work that way. When a credential sits in a Claude Tag Bundle, anyone who can work with Claude where that Bundle is attached can have Claude use it. With the Bundle attached to the general channel, each volunteer who can work with Claude there could have it call the donor database with the admin token, using any HTTP method.

She should give the secret only the access that Claude needs, which means a narrower token in place of the admin one. She can add it with the Claude Tag API, a beta available to Claude Enterprise organizations only.